**Am I right that Zoom RTMS sends transcripts and chat in the same kind of format? And what does a transcript message contain?**

Yes, both are delivered as JSON text with content type 5, named MEDIA_CONTENT_TYPE_TEXT. The partner-built Zoom plugin for Claude, in anthropics/knowledge-work-plugins, shows this structure for a transcript message in its RTMS media-types reference:

```json
{
  "user_id": "user_id",
  "user_name": "Speaker Name",
  "text": "Transcribed text content",
  "timestamp": 1234567890,
  "is_final": true
}
```

A transcript message therefore carries five fields: `user_id`, `user_name`, `text`, `timestamp` and `is_final`. The `text` field holds the transcribed speech, and `is_final` is true for finalized segments of the transcript.